The `k12-lesson-differentiation` skill (GitHub repository anthropics/k12-teacher-skills) gives Claude rules for drawings on its printable pages. A number line or other drawing keeps its end labels and marks inside its own box with room to spare, since whatever touches the edge is cut off. Cut-outs are drawn at true size. The skill also says, "Put nothing on a page that only works on a screen."